**One call succeeded and one failed: how many user messages go back to Claude?**

Exactly one. Results for all `tool_use` blocks in a Claude API response are returned together, including those flagged `is_error`. The history receives Claude's `response.content` as an assistant message first and the combined results as a user message second, after which `client.messages.create` runs again. In the Anthropic Python SDK this cycle repeats under `while response.stop_reason == "tool_use"`, with results collected in a `tool_results` list. `run_tool` below is application code.

```python
while response.stop_reason == "tool_use":
    tool_results = []
    for block in response.content:
        if block.type == "tool_use":
            try:
                result = run_tool(block.name, block.input)
                tool_results.append({"type": "tool_result", "tool_use_id": block.id,
                                     "content": json.dumps(result)})
            except Exception as exc:
                tool_results.append({"type": "tool_result", "tool_use_id": block.id,
                                     "content": str(exc), "is_error": True})

    messages.append({"role": "assistant", "content": response.content})
    messages.append({"role": "user", "content": tool_results})
    response = client.messages.create(
        model="claude-opus-5-6", max_tokens=1024, tools=tools, messages=messages
    )
```